Comparing a meeting's old and new topic is possible from a single sample message in the Zoom plugin's WebSockets event reference. The earlier value, "Weekly Team Sync", appears in `payload.old_object`, while `payload.object` next to it carries the meeting `id` and the new value, "Updated: Weekly Team Sync". The Zoom WebSocket event shown, triggered by a change to meeting settings, is `meeting.updated`.

```json
"payload": {
  "account_id": "abcD3ojkdbjfg",
  "object": {
    "id": 1234567890,
    "topic": "Updated: Weekly Team Sync"
  },
  "old_object": {
    "topic": "Weekly Team Sync"
  }
}
```